**`next_page` and `id` in an activity poll**

In an `order_by=updated_at` poll of `GET /v1/compliance/apps/sessions/remote` (Claude Compliance API, Claude Enterprise), `next_page` is the token to pass back as `page` until it is `null`, keeping all other parameters identical. The session `id` is the deduplication key: overlapping runs repeat sessions, and a single run can too if a session is active during it. Retain the latest entry, refetch the transcript even when `updated_at` is unchanged, and deduplicate its messages on `id` as well.